`id` and `workspace_id` are the two top-level identifier fields in a Safety Case file, the JSON request to investigate messages in Enterprise Frontier Safeguards (beta). `id` starts with `rvc_`. It names the Safety Case file and your response file, and the Safety Cases API uses the same value. `workspace_id` starts with `wrkspc_` and identifies the workspace that sent the messages; it's `null` if the messages name no workspace.